A bike-repair marketplace runs its troubleshooting bot on Amazon Bedrock. The bot currently trims chats with a home-made summarizer, and the reasoning Claude produced in the remaining turns no longer validates.

On models with preserved thinking, earlier thinking blocks are checked against the conversation that produced them. Where that check runs, a summary written by your own code breaks it. Compaction, where the API writes the summary, is accepted, so thinking in the turns kept afterward can stay valid.

On Amazon Bedrock, compaction with preserved thinking is in beta through the Messages API on only four models: Claude Fable 5.1, Claude Opus 5.5, Claude Sonnet 5.5, and Claude Haiku 5.5. The developer should run the bot on one of those, replace the summarizer with a request that sets `compaction` to `{"type": "summarize"}`, and include the `compact-2026-09-04` beta header.